# Runbook: four stages from an empty Entra tenant to a Claude API call

This runbook covers Workload Identity Federation for managed identity platforms: Azure VMs, VM Scale Sets, App Service, Functions and Container Apps.

**Stage 1: register the audience.** No token request succeeds until the Claude API audience exists in Microsoft Entra ID as an app registration with a service principal. With the registration's client ID in `APP_ID`, run:

```bash
az ad app update --id "$APP_ID" \
  --identifier-uris "api://$APP_ID" \
  --set api.requestedAccessTokenVersion=2
az ad sp create --id "$APP_ID"
```

The update assigns the identifier URI and selects v2.0 tokens, which Anthropic's setup assumes. A reused registration may still emit v1.0 tokens, whose claims differ in name and value. Skipping this stage produces "resource not found in tenant": `AADSTS50001` from managed identity endpoints, or `AADSTS500011` from the Entra token endpoint.

**Stage 2: attach the identity.** On the resource's **Identity** page in the Azure portal, switch on **System assigned** or attach a user-assigned identity. A local token endpoint then becomes available to the workload.

**Stage 3: configure Anthropic.** Create a federation issuer for the tenant's Entra issuer, a service account, and a federation rule that matches the token's claims. The operator needs Claude Console permission to create all three for the organization. Managed identity tokens can span up to 24 hours between `iat` and `exp`, so the issuer needs `max_jwt_lifetime_seconds: 86400`. The Console's **Connect workload** wizard sets `7500`, so edit the issuer afterward.

**Stage 4: exchange and call.** The workload submits its Entra token to `POST /v1/oauth/token`, receives an `sk-ant-oat01-...` access token, and uses that token for its requests to Claude.